**Q: For a full-November cost report in Python, what dates do I pass, and where does the key go?**

Pass `2026-11-01T00:00:00Z` and `2026-12-01T00:00:00Z`, and put your Analytics API key in the `ANTHROPIC_API_KEY` environment variable. This Python SDK request to the Usage and Cost Analytics API returns November's cost by claude.ai project and by the value of the `cost_code` project tag (a beta report for Claude Enterprise organizations):

```python
client = anthropic.Anthropic()

rows = client.beta.organization.analytics.cost.list(
    starting_at="2026-11-01T00:00:00Z",
    ending_at="2026-12-01T00:00:00Z",
    group_by=["claude_project_id", "tags.claude_project[cost_code]"],
    limit=1000,
)
```

For a different month, change `starting_at` and `ending_at` together. Swap in your own tag key for `cost_code`, and keep `claude_project` as it is.